**An extraction pipeline that fails on Claude Mythos 5.1**

Suppose a pipeline needs tool inputs that always match its schema, and its requests begin returning 400 errors once pointed at Claude Mythos 5.1 or Claude Fable 5.1. On those models, the schema guarantee comes from structured outputs or strict tool use, and `auto` and `none` work as they did before. The cause of the errors, from the September 1, 2026 launch, was a `tool_choice` of type `any` or `tool`.